"Building Effective Human Agent Teams (Beta)" was made by the kind of team it teaches about. A human-agent team, meaning people and AI agents working together, created this Claude Academy course. The humans wrote and researched all of the content. The agents had a different part in the work: they helped with refining animations and exercise ideas.